**When did the C# AWS package gain OAuth, auth profiles and identity federation?**

Three ways of handling authentication reached the client in the Anthropic C# SDK's AWS package on the same day, 2026-05-05. They were interactive OAuth, auth profiles, and Workload Identity Federation. A C# developer tracing any of these capabilities back through the package's history will find that they were introduced in version 0.3.0 of Anthropic.Aws.